A daily portfolio re-evaluation is the example that Anthropic's Deal Desk starter README gives for running a Claude Managed Agents agent on a recurring timetable. It is one of the optional extras after the workshop's core TODOs, alongside making the grader stricter by tightening the rubric file `seed/outcomes/outcome-schema.json`. For the recurring run, the README proposes a scheduled deployment, set up by supplying a cron schedule to `client.beta.deployments.create()`.